**Q: Minimum Go version for Anthropic's Go SDK? Our build machines are still on 1.22.**

Go 1.25 is the minimum. The Anthropic SDK for Go, the library for calling the Claude API from Go applications, states its requirement as Go 1.25+, meaning version 1.25 or any later release. Go 1.22 falls below that line, so your build machines need a newer Go toolchain before you adopt the SDK. Once they run Go 1.25 or later, you can add the dependency with:

```sh
go get -u 'github.com/anthropics/anthropic-sdk-go/v2@v2.27.0'
```